Typing `plugins/weather` in the Claude plugin directory's submission form when the repository's folder is really `Plugins/weather` makes validation stop, because capitalization has to match exactly. A folder such as `my plugins` on the way to the plugin has the same effect, since a space is outside the allowed set of letters, digits, dots, hyphens, and underscores. Both mistakes fail the developer portal's plugin-path check, which reports **Couldn’t validate that repository** and lists no findings.